Swapping a deck's fonts for typefaces that every computer has is a choice you make when saving a Claude Slides deck as a PowerPoint file. The Download option that makes this swap is "PowerPoint, basic fonts". Claude Slides lists one other PowerPoint format next to it, named "PowerPoint, current fonts", for a copy without that replacement.